# Empty or incomplete model picker with an LLM gateway

A user opens the model picker in Claude Desktop on third-party (3P) and finds no models, or fewer than expected. Two things deserve a look. One is what the LLM gateway returns for `GET /v1/models`. The other matters whenever that endpoint is unreachable or fails: the picker then uses a fallback list, and a fallback with no entries leaves nothing to choose from. That fallback is your `inferenceModels` list.